**Seeing how many workers are still checking in**

Fatima maintains a fleet of processes at a university lab that ask a Claude environment for jobs. To learn how many are alive, she had each one touch a file on a shared drive every minute, and the arrangement breaks whenever the drive is remounted.

The Claude API keeps a comparable figure. In the `BetaSelfHostedWorkQueueStats` object from the beta Get Queue Statistics endpoint, `GET /v1/environments/{environment_id}/work/stats`, the `workers_polling` field gives the number of workers that have polled for work in the last 30 seconds. Its value is a number or null.

One condition applies: the field requires `worker_id` to be sent with poll requests. Fatima should make sure that her processes include `worker_id` when they poll, allow for null in her parser, and remember that the count looks back only 30 seconds.